Only one endpoint type on the first-party Claude API takes a 300 MB request: the Files API, with its 500 MB maximum. The same payload would exceed the Batch API's 256 MB and the 128 MB limit that applies to both the Messages API and the Token Counting API. In those cases Cloudflare rejects it ahead of the API servers, with status 413 and the type `request_too_large`. These limits describe the first-party API, not other platforms.